Whether a Claude connector's storage serves parts of a file shows in two responses: `200` for a whole fetch, followed by `206` containing the file's bytes 100 to 199. To produce them, pick a non-repeating file of 300 bytes or more, call the MCP tool that returns it, and request the target URL from the result with `curl`, first plainly and then for that byte span. Get a fresh URL in between if each one works only once. Downloads use the experimental `io.modelcontextprotocol/files` extension, and the option for the second request is:

```bash
curl --range 100-199 'URL'
```